A whiteboard app exports each sketch as a PNG that exists only in memory, with no public address. Its developer wants a written summary from Claude without hosting the picture anywhere.

A base64 image source embeds the encoded image in the request body itself. With the Anthropic Python SDK and `claude-opus-5-6`, where `png_bytes` holds the exported sketch:

```python
import base64
import anthropic

image_data = base64.b64encode(png_bytes).decode()

client = anthropic.Anthropic()
message = client.messages.create(
    model="claude-opus-5-6",
    max_tokens=1024,
    messages=[{
        "role": "user",
        "content": [
            {"type": "image",
             "source": {"type": "base64", "media_type": "image/png", "data": image_data}},
            {"type": "text", "text": "Describe this image."},
        ],
    }],
)
print(message)
```

The `source` object carries two values besides its type. `media_type` names the format, here `image/png`, and `data` holds the encoded string. The text block with the instruction follows the image in the same content list, which is the order Claude works best with.